A code-review tool has always called Claude with keys that its customers paste in. Planning a switch to customer-approved billing, the developer assumes that a customer who still pays also keeps their own rate limits and account settings.

Under Linked billing, offered through the Claude Platform OAuth beta, who pays and where a request runs are separate things. Once a customer moves off their own API key, their requests run in your organization, so your rate limits and your data terms govern them. These customer-side arrangements don't apply to the requests:

* zero data retention
* business associate agreement (BAA)
* customer-managed encryption keys (CMEK)
* IP allowlist

Before migrating the code-review customers, the developer should weigh this change and plan the traffic against the tool's own rate limits.